**`claude_code_runner_pool_updated` (Compliance API activity)**

`claude_code_runner_pool_updated` appears in the Compliance API activity feed, `GET /v1/compliance/activities`, when the settings of a self-hosted Claude Code runner pool were updated. The `runner_pool_id` field identifies the pool, for example "ccpool_01HX...", and `display_name` holds the pool's name as it stands after the update. An optional field, `previous_display_name`, holds the name from before the update. That field is absent in two cases: the name was unchanged, or the previous value was unavailable.